Among the skills in the Expo plugin for Claude are `eas-app-stores`, `eas-hosting`, `eas-observe`, `eas-simulator`, `eas-update` and `eas-update-insights`. In the plugin's listing in the Claude marketplace on claude.com, the description of every one of these six skills opens with the same label, "EAS service (paid)."